A value of 1970-01-01T00:00:00Z in a Claude organization settings update means that default listing reaches every artifact shared across the organization. In general the timestamp in `current_value` is a cutoff: anything created earlier is left out of default listing. If the organization had no cutoff before, `previous_value` is null. Parsers of the Compliance API feed (`GET /v1/compliance/activities`) should read these fields as optional, nullable date-time strings instead of booleans when the update's type is `artifact_listed_by_default_since`.